An office coordinator at a fabrication company has been told to gather paperwork for a setup session. She has scans, spreadsheets and text files, and she asks whether she must convert them or pick only a few.

Neither is needed. The document intake prompt in the `onboarding` skill of the Claude for Manufacturing plugin opens with: "Drop in whatever you have from this list — any count, any format. I'll read through them and only ask what they don't answer."

The skill tells Claude to name exact documents and to group them, so she has a concrete list to work from. There are four groups:

- Production and maintenance data
- Quality
- Quoting and commercial
- Plant setup

The prompt closes by saying that anything else she thinks is relevant is fine too.